**Worked Example: Choosing Claude Marketplace Plugins for a Product Team**

Suppose a product team tracks work in Jira, designs in Figma, keeps notes in Notion, stores app data in Supabase, makes launch graphics in Canva and talks in Slack. It wants Claude connected to each. In the Claude Marketplace this is the job of plugins, which connect a team's apps, data and tools to Claude. The team matches each need to a listing.

1. **Reading and updating tickets.** The Atlassian plugin searches, reads and updates Jira, along with Confluence, Bitbucket, Loom and other Atlassian apps. It works with the user's existing Atlassian permissions.
2. **Moving from design to code.** According to its listing, the Figma plugin generates diagrams and better code from Figma context, which fits the engineers who build from the designs.
3. **Working with notes.** The Notion plugin connects a Notion workspace so that it can be searched and updated and can power workflows across tools.
4. **Handling the backend.** Databases, authentication and storage are managed through the Supabase plugin.
5. **Preparing launch graphics.** With the Canva plugin, designs in Canva can be searched, created, autofilled and exported.
6. **Keeping everyone informed.** Sending messages, creating canvases and fetching Slack data belong to the Slack plugin.

The result is six plugins: Atlassian, Figma, Notion, Supabase, Canva and Slack. Two of them concern design, and their listed functions differ. Canva's plugin acts on Canva designs themselves, while Figma's uses Figma context as the input for diagrams and code.